While Claude Code was halfway through building a settings screen, Raj typed "use tabs, not a sidebar" without waiting for it to finish. Later he runs `/rewind`, hoping to return the files to the moment he interjected. His message appears in the list with the label **No code restore**.

The label means the message has no checkpoint of its own. A checkpoint is a restore point for files Claude edits, and Claude Code creates one for each prompt that starts a turn. A message typed while Claude was still working arrives in the middle of a turn, so the rewind menu can mark it this way.

Raj can still select the prompt that started the turn and restore code there, though that reverts Claude's file edits from the entire turn.